Conversation synchronization in Claude for Education covers every platform on which a student can use the university-sponsored account: the web browser at claude.ai, Claude for Desktop on macOS or Windows, and the mobile apps for iOS and Android. Because all of these platforms sync conversations, a chat begun on one device can be continued on a different one.